**When an MCP client can forget a task it no longer wants**

While an asynchronous task runs, a Model Context Protocol (MCP) client keeps bookkeeping, such as which `inputRequests` keys (the server's requests for client input) it has already responded to. A client that abandons the task does not have to hold that data until the status reads `cancelled`, and further `tasks/get` polling for that status is unnecessary. In the Tasks Extension (SEP-2663, created 2026-04-27), the moment at which all of the task's state MAY be discarded is when the client sends `tasks/cancel`.